Holding a long encoded string from a whiteboard snapshot, the developer of a meeting-notes tool is unsure which field takes it and where to say that the picture is a PNG. A first draft pasted the string into the question text.

The Claude API gives a base64 image three fields, all inside the `source` of a `type: "image"` block. `source.type` is `"base64"`. `source.media_type` declares the format, for example `"image/png"`. `source.data` holds the encoded string. In the TypeScript SDK:

```typescript
import fs from "fs";

const boardData = fs.readFileSync("whiteboard.png").toString("base64");

const response = await client.messages.create({
  model: "claude-opus-5-6",
  max_tokens: 16000,
  messages: [
    {
      role: "user",
      content: [
        {
          type: "image",
          source: { type: "base64", media_type: "image/png", data: boardData },
        },
        { type: "text", text: "List the action items on this whiteboard" },
      ],
    },
  ],
});
```

The question keeps its own text block, separate from the image data.